On a build machine at a hardware-firmware startup, the process that executes an agent's work can't authenticate. The developer generated a key for the environment in the Claude Console, pasted it in, and pointed the process at the AWS endpoint.

That process is a self-hosted worker for Claude Managed Agents, and the key is the wrong kind. Environment keys generated in the Claude Console don't work with the Claude Platform on AWS endpoint. A worker on a self-hosted environment authenticates there with AWS IAM (SigV4 request signing) or with an API key generated in the AWS Console. This is one way the platform differs from first-party Claude Managed Agents.

The developer's fallback idea, an OAuth flow, won't help either. OAuth authentication is not supported on Claude Platform on AWS, where SigV4 and API keys are the two authentication methods.